The `finally` block of a Python async tools loop on the Claude Messages API closes out calls still marked running. It collects finished results, gives each unfinished call a failed result, stops the work and adds the results to `messages`. It sends no request. The results matter if the conversation is saved and sent again later.

```python
# stop: threading.Event; executor: ThreadPoolExecutor; running: futures by ID
try:
    run_loop()
finally:
    unsent = take_finished(0)  # your helper: final results of finished calls
    for tool_use_id in running:
        unsent.append({"type": "tool_result", "tool_use_id": tool_use_id, "status": "failed",
                       "content": "This tool call was stopped before it finished. Its outcome is unknown."})
    running.clear()
    stop.set()
    executor.shutdown(wait=False, cancel_futures=True)
    if unsent:
        add_results(unsent)  # your helper: writes results into messages
```